`require_loaded_settings` is a Claude apps gateway setting that, when turned on, rejects most programs other than Claude Code that use a developer's gateway token. It doesn't stop every such program. The gateway can't verify which program is signing in, and another program can send the same `user_agent` value as Claude Code. The setting acts on requests by rejecting them, whereas the `user_agent`, `client_ip`, and `request_id_from_client` fields in `inference` audit events only help an administrator spot them.